**Reusing a container and loading skills into it**

Carrying the same container from one request to the next, and loading up to 20 skills into it, are both handled by one setting in the beta Messages API (`POST /v1/messages`). That setting is `container`. The object form has room for an optional `id` and an optional `skills` array, while the shorter form is just a string identifier:

```json
{
  "container": "<container id>"
}
```